Claude Tag transcripts and the other remote session transcripts in the Compliance API all come from sessions in the cloud, and neither group has a default retention period. For Claude Tag, deletion is tied to the channel or Slack workspace: removing a channel, deleting the channel in Slack, or disconnecting a Slack workspace deletes the transcripts. The Compliance API cannot return them afterward, so export them to your own archive on ingestion if you must retain them.